`ANTHROPIC_API_KEY` is the environment variable that lets Claude Code authenticate in the terminal with an Anthropic Console API key. The user exports the variable first and starts Claude Code afterward:

```
export ANTHROPIC_API_KEY=sk-ant-…
claude
```

Here `sk-ant-…` stands for the full key. This method applies when the organization has provisioned access through a Console API key; organizations on a paid Claude plan sign in with `/login` instead.